**Q: So the output of `call-list` is basically a dashboard with charts that replaces the chat answer?**

A: No on both counts. The `call-list` skill in Anthropic's Small Business plugin gives a chat summary in order: the ranked call list with talk tracks, then proposed calendar blocks for confirmation, then follow-up drafts with a question about which to send. Alongside that summary, never replacing it, the skill renders a CALL SHEET artifact in the house style (`../../shared/artifact-style.md`), meant to be printed and used while dialing. Each lead gets one print-friendly row with the call goal, two or three short talking points and a blank outcome line to write on. It is a work sheet rather than a dashboard, so it has no stat tiles and no charts.